Several settings levels can contribute text to a Claude Tag workspace's `instructions`, so the origin of that setting is reported as an array:

```json
"instructions": [
  {
    "slack_channel_id": "slack_channel_id",
    "type": "slack_channel"
  }
]
```

The origins of `enabled`, `environment_id`, `guest_policy`, `model` and `reply_mode` are each a single source object or null. In the Claude API's beta List Slack Workspaces response (`GET /v1/organizations/claude_tag/slack_workspaces`), these six entries mirror the keys of `settings` and make up the workspace's `sources` object.